The report template of Anthropic's initiating-coverage skill, in the equity-research plugin of anthropics/financial-services, sets a target of 20-30+ charts throughout the report. It also states what it calls a "CRITICAL PRINCIPLE" about placement: charts should be embedded within the text, not grouped on separate pages. Every page other than the table of contents should carry at least one chart or table.